Marcus manages operations at a conference organizer. His staff create webinars by hand, add colleagues one at a time and pull attendance reports from a browser. He asks a developer whether code could take over this work, or whether only basic meeting scheduling can be automated.

The `build-zoom-rest-api-app` skill, part of the partner-built Zoom plugin in Anthropic's knowledge-work-plugins repository, gives a sense of the scope. According to that skill, the Zoom REST API provides 600+ endpoints for programmatically managing meetings, users, webinars, recordings, reports and all Zoom platform resources. An endpoint is one address and method that a program calls to perform an action.

Webinars, users and reports, the three things Marcus's staff handle manually, are all on that list. The skill offers guidance for building such server-side integrations, so his developer can use it to find the endpoints for each task.